The Benchling integration in Claude suits computational biologists and informatics teams. They can use it to ask governance questions and to assemble curated datasets from data on the Benchling R&D platform. Those datasets can then be used for deeper analysis or shared across teams. Results follow the access permissions already set in Benchling.